One subagent of the fictional Tamberwick Home support desk belongs to an outside party: the insurer operates it, not the company. It holds a conversation with the customer that spans several turns, and that very conversation has to serve as the claim record. On this evidence the answer key of the anthropics/single-agent-loop-kit support-desk example leaves the subagent alone. Its name is `claims`, and its verdict is `keep`.